Claude Mythos 5.1 has a context window of 1M tokens and can generate up to 128K tokens of output. The 128K figure is the limit on the synchronous Messages API. For input, the model accepts both text and images, and what it produces is text. These specifications are the same as those of Claude Fable 5.1, though Claude Mythos 5.1 is open only to verified organizations.